Anthropic's Claude Science product guide distinguishes connectors from scientific data skills by where the answer lives. It advises a connector when the answer is in the organization's own systems, such as an ELN, a CTMS, or a regulatory document repository, and entitlements matter. It advises a scientific data skill when the answer is in the public record and the value lies in querying it precisely, reproducibly, and in combination with other sources. According to the guide, most real questions use both.